**Q: Our chat backend appends every assistant message to the transcript, no exceptions. Is that OK when a Claude structured outputs reply stops with `schema_enforcement_failed`?**

No, that case needs an exception. The stop reason `schema_enforcement_failed`, which can appear on models later than Claude 5.5, marks a response that didn't match your schema. The first recovery step is to throw that response away, and that involves two things:

- Leave the message out of your conversation history, so later requests don't carry it.
- Don't execute any tool calls it contains, even ones that look complete.

Put the `stop_reason` check ahead of both the code that appends to the transcript and the code that dispatches tools. Once the response is discarded, you can send the request again from your own code.